# Reading a Bundle in the Claude Tag API

In the Claude Tag beta organization API, a Bundle is an object that can be attached to Slack channels and Slack workspaces. It has a name, a description and instructions, and it can hold Plugins, GitHub repository access, credentials and domain rules. No single read returns all of this. Get Bundle returns the one Bundle and omits what it grants, so a complete picture takes five requests:

```
GET /v1/organizations/claude_tag/bundles/{bundle_id}
GET /v1/organizations/claude_tag/bundles/{bundle_id}/plugins
GET /v1/organizations/claude_tag/bundles/{bundle_id}/repositories
GET /v1/organizations/claude_tag/bundles/{bundle_id}/credentials
GET /v1/organizations/claude_tag/bundles/{bundle_id}/domains
```

The second request, Get Bundle Plugins, answers with the identifiers of the Plugins that the Bundle holds.

The third, Get Bundle Repositories, reports the GitHub repositories to which the Bundle gives Claude either write access or read-only access, using each repository's current name. Two kinds of access are missing from its response: access to repositories that belong to a personal account, and access that Claude's GitHub App is unable to use at present.

List Bundle Credentials, the fourth request, sorts the Bundle's credentials by `created_at` with the newest first and includes no secret. A single credential can be fetched with Get Bundle Credential at `GET /v1/organizations/claude_tag/bundles/{bundle_id}/credentials/{credential_id}`, which withholds the secret as well. The request that creates a credential does not return it either, because no response returns a credential's secret.

List Bundle Domains comes last. It shows the hosts that the Bundle allows or blocks, again with the most recently created entries at the top according to `created_at`. Entries are added to that list with a `POST` to the same `/domains` path.